**Q: I create Grafana silences at `.../api/v2/silences`, so ending one is just DELETE on `.../silences/{id}`, yes?**

Close, but the path for a single silence is singular. The grafana-api skill's reference (grafana plugin, anthropics/claude-tag-plugins) gives `GET/DELETE /api/alertmanager/{am}/api/v2/silence/{id}` to fetch or expire one silence. The plural `GET/POST /api/alertmanager/{am}/api/v2/silences` is for listing and creating. In both paths, `{am}` is `grafana` or an external Alertmanager datasource UID.

The create body has these fields:

```
{"matchers":[{"name","value","isRegex","isEqual"}],"startsAt","endsAt","createdBy","comment"}
```

Each matcher carries `name`, `value`, `isRegex` and `isEqual`, and the `startsAt` and `endsAt` timestamps are written in RFC-3339 format.